**Who can link an app before it is live**

Until an OAuth app for Linked billing (beta on the Claude API) goes live, linking is limited to people whom the developer has listed. When trying the flow on a test customer, meaning a second Claude organization that the developer owns, pick an approver who holds either the Billing role or the Admin role there. Then add that person by Claude email address to the list that controls pre-launch linking, the app's **Test users** list.